Paper prices change weekly, so a print shop has Claude fetch its supplier's rates. The click comes back before the file does, and Claude has already asked for a picture of the page. Which reply mentions what?

The browser use tool (`browser_toolset_20260801`) spreads the report over two results. The click on "Download price list (CSV)" (`ref_8`) gets a `download_started` entry in its `browser_state` block's `state_changes`, with `download_id` `"dl-1"` and the URL the file is finally served from, after redirects. If the file finishes during the later `screenshot` call, that result's `content` holds the image, a text block such as `Screenshot captured.`, and this block with the same ID:

```json
{
  "type": "browser_state",
  "tabs": [
    { "tab_id": "tab-2", "title": "Pricing", "url": "https://example.com/pricing", "active": true }
  ],
  "state_changes": [
    { "type": "download_completed", "download_id": "dl-1", "url": "https://example.com/pricing/price-list.csv", "size_bytes": 48213 }
  ]
}
```